**Will generated documents bloat my API response?**

*We're planning a job where Agent Skills might produce a deck, a workbook and a PDF in one go. Do all those bytes come back inline in the Messages API response?*

No. Agent Skills create Excel, PowerPoint, PDF and Word documents while code execution runs, and the Claude Messages API response refers to each created document by its own `file_id`. Three files means three IDs, found inside the code-execution tool result blocks.

The content itself comes from a separate step: you must download each file through the Files API using its ID. In the Python SDK that call is `client.files.download(file_id=file_id)`. Once downloaded, a file can be saved locally or processed however your job needs.